**Chart digest or exact version: Argo CD and a new MCP tunnel release**

`targetRevision` takes the chart's digest when Argo CD 3.1 or later moves a Claude Enterprise MCP tunnel to a new release. Versions before 3.1 need a different route: copy the verified chart into a registry under your control that has immutable tags, then set the chart's exact version. On either version, leave the chart setting alone until the upgrade's checks have passed.